**Q: Huge integers in the toml TypeScript port, past 2^53: who won?**

Translation A, the rulebook-based port. The run1-toml difference report in Anthropic's code-migration-kit-with-claude-code repository ruled "rulebook right." For `2**53`, A's `Number.isInteger` dispatch emitted `9007199254740992`, matching the output of Python toml 0.10.2. Translation B, the scratch baseline, gated on `Number.isSafeInteger` and sent the value through `formatFloat`, emitting `9007199254740992.0`. That silently converted a TOML integer into a TOML float.

The rulebook covered this explicitly: its S2 row says integers beyond MAX_SAFE_INTEGER get a TODO marker and are translated as number, which produced the parity-correct output. B had also added `bigint` support, which the report called out-of-scope scope creep but harmless.